`aws-external-anthropic:ListAccountRateLimitIncreaseRequests` makes the **Request higher limits** button visible in the Claude Console for Claude Platform on AWS. Without it, **Contact sales** appears in the button's place and no error message is shown. A second action, `aws-external-anthropic:CreateAccountRateLimitIncreaseRequest`, allows sending, and the form returns an error if it is missing. The signed-in IAM principal needs both in addition to the Admin role, because the feature goes through the AWS gateway. Both are account-scoped, so grant them with `"Resource": "*"`.